# From Ticker to Unit Economics: The Opening Sequence of Task 1

This sequence traces the first two steps of Task 1 (Company Research) in the initiating-coverage skill, found in the equity-research plugin of Anthropic's anthropics/financial-services repository.

**Start.** Only a company name or ticker symbol is needed. The goal is a 6,000-8,000 word Company Research Document on the company's business, management, competitive position, industry and risks.

**Step 1, Initial Data Collection**

- *First,* the company website is read: About pages, product pages, customer case studies and any key metrics, such as employees or customers.
- *Second,* if the company is public, its latest 10-K comes from SEC EDGAR, together with the most recent 10-Q and the latest DEF 14A proxy statement. Filing dates are noted.
- *Third,* the latest earnings transcript, the most recent investor presentation and press releases from the last 12 months are read.
- *Fourth,* basic facts are documented: founding date and story, headquarters, employee count, products or services and key customers.

**Step 2, Business Model Analysis**

- *First,* revenue streams are mapped by what is sold, how it is priced (subscription, transaction, license and so on), who pays and typical deal sizes.
- *Second,* customers are segmented as enterprise, SMB (small and medium-sized business) or consumer. Industries served, geographic distribution and concentration among the top 10 customers are examined.
- *Third,* go-to-market is documented: direct sales versus channel partners, sales cycle length, customer acquisition strategy and distribution model.
- *Fourth,* unit economics are identified. These are gross margins, net revenue retention, payback periods and, if available, LTV/CAC (customer lifetime value relative to customer acquisition cost).